Running a weekend workshop for a university robotics club, a graduate student wants members to learn prompting by working through examples before they add Claude to the club's parts-inventory helper. Slides bored last year's group.

Anthropic's GitHub prompting tutorial suits this audience. It is interactive, filled with examples, and teaches prompt engineering fundamentals. The repository is `anthropics/prompt-eng-interactive-tutorial`:

```
https://github.com/anthropics/prompt-eng-interactive-tutorial
```

She should give the group one warning at the start. The tutorial was written for Claude 3 models, so some of its advice may not match current guidance. Wherever the tutorial and Anthropic's "Prompting best practices" page disagree, "Prompting best practices" is the one to follow. That page is the living reference and includes model-specific tuning guidance for Claude's latest models, so members should keep it open while they work through the tutorial.